A director of strategy plans to test an AI agent with just the finance group, chosen by executive decree. A colleague asks how she will know whether good results came from the tool or from that particular group.

Anthropic's Claude Cowork deployment guide recommends piloting with two or three champion teams rather than one. A single team gives one data point, it says, while a handful gives enough to separate the pattern from the team.

The guide also says how to choose them: pick teams with a motivated lead who is already experimenting with AI, because they will surface the real use cases faster than a top-down mandate will. Following that advice, the director would add one or two more groups to her Claude Cowork pilot and select them by looking for leads who have already been trying AI in their work.